The Early Reachability Audit stage of the attack-surface-analysis skill, part of the Claude Security plugin for Claude Code, gives Claude four pieces of work. Claude is told to recover the authentication boundary and the protocol state machine from the code itself, and to compare the message ordering the code implements against the ordering that is required. Every claim that a path is reachable must be proven with a recorded trace. The result is a ranked audit inventory in which intended early reachability is separated from unintended early reachability.